When a federation rule in the Claude API is to be archived, the request uses the **POST** method and must be authorized by an OAuth access token that has the `org:admin` scope. That token comes from `ant auth login --scope org:admin` or from a workload identity federation rule, and an Admin API key cannot replace it. The operation is Archive Federation Rule, reached here:

```
POST /v1/organizations/federation_rules/{federation_rule_id}/archive
```